To check how much was actually charged to an organization's payment method for a Claude Team plan invoice, the invoice total is not always the right number. Existing account credit, shown as an applied balance, is subtracted from the total first, and the payment method covers what is left. On an invoice for a Team plan bought directly on the web, that remaining figure is labeled "Amount due."